Adding a plugin to Claude Code from inside VS Code involves two choices: which plugin, and at what scope. In the Claude Code VS Code extension, both are made in the plugins dialog, which appears after typing `/plugins` in the prompt box of the chat panel. The user finds the row for the desired plugin, clicks that row's **Install** control, and then selects the scope. Plugins are how skills, hooks, and MCP (Model Context Protocol) servers can be added to Claude Code.